An HR onboarding bot sends requests to claude-opus-5-6 with a backup listed in `fallbacks`. During one long training outline the first model refuses, the backup takes over, and then the backup's response pauses. The developer's instinct is to rewrite the next request so that `model` names the backup directly.

That edit should be left out. When a request uses server-side fallback and enables Resumable Messages (beta on the Claude API, header `resumption-2026-10-08`), a paused turn is resumed with `model` and `fallbacks` kept the same. The model that paused continues the turn, even if it is the fallback model, so the backup carries on with the outline although `model` still says claude-opus-5-6.

The resuming request has no safety net of its own, because it doesn't fall back. If it is refused, the bot starts the turn again, or might retry on another model if the pause was `pause_turn`.